A developer at a bicycle manufacturer is designing a dashboard table with one row per Slack channel, showing Claude's configuration and the origin of each value. She needs to know which columns the data can fill.

Reading a channel from the Claude Tag API (beta, Claude Enterprise organizations only) with `include_inherited` set to `true` returns an object of type `slack_channel`. It contains:

- `id`: the channel's `slch_` ID.
- `slack`: Slack's own identifiers, `workspace_id` and `channel_id`, such as `T01ABCD2EFG` and `C05HJKL6MNP`.
- `settings`: the values that apply, namely `enabled`, `instructions`, `model`, `environment_id`, `guest_policy` and `reply_mode`.
- `sources`: the origin of each of those six settings, under the same keys.

She can pair each key across the two objects. For example, `settings.model` may be `"claude-opus-5-6"` while `sources.model` has type `slack_channel`. Some values can be `null`, such as `environment_id` or `reply_mode`.